Up to 336 hours (14 days), or as little as 0, is the range a Claude for Government administrator can give members for postponing a Claude Desktop restart once the app notices a changed configuration. That value is **Restart deadline for configuration changes**, honored by version 1.40609.0 or later. A separate range of 1 to 72 hours limits how long an already downloaded update sits before Claude Desktop restarts and installs it, and it is called **Restart deadline for updates**. Left unset, each follows Claude Desktop's default.